Time from an escape (defective parts reaching a customer) to an issued request for quote from an alternate source is measured in two segments with different owners. `ncr-writeup` and `root-cause-capa` answer for detection and investigation, and `supplier-quote-request` answers for the sourcing handoff. A separate metric, escape response time, belongs to `ncr-writeup` alone. Those three skills are the members of Chain 5 in Anthropic's Claude for Manufacturing plugin, a chain named `supplier-escape-to-alternate-source`.